IAM roles for Claude Models on Google Cloud (Anthropic managed), such as `roles/claude.user`, are granted on the Google Cloud project. A grant therefore covers every workspace in that project. If a project has two workspaces and a developer holds `roles/claude.user` on it, the role applies to both. Teams that need separate access should each get their own Google Cloud project.